The text under Lucía's linen aprons on Etsy has grown long and tangled over the years. She wants it shorter, but it holds measurements, fabric content, washing instructions and shipping information, and she is afraid an edit would drop them.

The SEO Optimize Listing for Etsy plugin in the Claude marketplace has a skill for this, called improve-description. It rewrites an Etsy listing description so that both buyers and Etsy search understand it, while keeping every size, material, care, licence and delivery detail. Four of those five kinds of detail are what Lucía wants protected. The skill is meant for when a seller asks to improve, rewrite or shorten a description.

Once she has added the plugin to Claude, she can ask it to shorten the apron description. The plugin's marketplace listing says the seller approves every change.